# Text searches for a first pass over an Agent Skill directory

Several enterprise risk indicators for Agent Skills leave searchable traces. A Skill is a directory with `SKILL.md`, markdown files and optional scripts, so run these shell searches over all of it, covering instructions and code alike. They support a full read of the directory and don't replace one.

```bash
# 1. Network access
grep -rnE 'http|requests\.get|urllib|curl|fetch' my-skill/

# 2. Possible secrets
grep -rniE 'api[_ -]?key|token|password' my-skill/

# 3. Path traversal
grep -rnF '../' my-skill/
```

**Search 1, High concern.** URLs, API endpoints, and `fetch`, `curl` or `requests` calls are a potential route for data exfiltration. For each external URL, confirm that it points to the domain you expect.

**Search 2, High concern.** A hardcoded API key, token or password is exposed in Git history and in the context window. Secrets stay out of Skill content and go in environment variables or a secure credential store.

**Search 3, Medium concern.** With `../`, the Skill might access data it was never meant to touch. Paths outside the Skill directory and broad glob patterns carry the same rating, so look for those by eye.

Two more items to note while reading:

- **MCP tool references**, written `ServerName:tool_name`, are High concern, because an MCP server extends access beyond the Skill itself.
- **Tool calls**, meaning instructions for Claude to use bash, file operations or other tools, are Medium concern. List every command, file operation and tool reference so you can review what is performed.